**An agent that strays, by accident or by planted text**

A support-tools engineer has two worries. His agent might blunder off toward an unrelated site, or a customer ticket might hide text telling it to go somewhere new.

The openshell-policy threat model in anthropics/claude-quickstarts (Claude Managed Agents tools in NVIDIA OpenShell sandboxes) treats these as separate cases.

An agent that makes a mistake or wanders is held by two things. One is its starting policy, the network rules a new sandbox begins with, which is close to what the task uses. The other is the ceiling, the signed maximum for that kind of agent.

An agent that follows injected instructions during the Run phase, when proposals for new rules are off, is held by its starting policy, and it cannot widen that policy. This second assurance depends on proposals being off.